**Per-teammate permission modes**

Per-teammate permission modes can't be set at spawn time in Claude Code agent teams. A team consists of a lead session and teammates, which are separate Claude Code instances with their own context windows. When a teammate is spawned, there is no option to assign it an individual permission mode. This counts as a current limitation of agent teams, which are experimental and disabled by default.